**Why the export stops at 20**

Grace supports a large consulting firm's Claude Enterprise workspace. Her export of connected MCP servers always has exactly 20 rows, though she knows there are far more.

List Connectors (`GET /v1/organizations/connectors`), in the beta Connectors API for Claude Enterprise organizations only, is paginated. Each response holds a `data` array of connector objects and a `next_page` value, which is a token or null. The `limit` parameter sets the page size: the default is 20, the minimum 1 and the maximum 100. To continue, Grace passes the previous `next_page` as `page`. The cursor is opaque, so she sends it back unchanged:

```bash
curl -G https://api.anthropic.com/v1/organizations/connectors \
    --data-urlencode 'limit=100' \
    --data-urlencode "page=$NEXT_PAGE" \
    -H 'anthropic-version: 2026-10-21' \
    -H 'anthropic-beta: ce-connectors-2026-09-16' \
    -H "Authorization: Bearer $ANTHROPIC_API_KEY"
```

Her first request omits `page`, and she repeats the call while `next_page` holds a token.